**`permissionDecision` in a Claude Agent SDK `PreToolUse` hook**

`permissionDecision` is set inside `hookSpecificOutput` by a `PreToolUse` hook, the Claude Agent SDK callback that runs when a tool call is requested. It takes `"allow"`, `"deny"`, `"ask"` or `"defer"`. Two related fields live beside it, `permissionDecisionReason` and `updatedInput`. A callback that returns `{}` makes no decision, and the normal permission flow applies.

```python
async def guard(input_data, tool_use_id, context):
    if input_data["tool_input"].get("file_path", "").endswith(".env"):
        return {
            "hookSpecificOutput": {
                "hookEventName": input_data["hook_event_name"],
                "permissionDecision": "deny",
                "permissionDecisionReason": "Cannot modify .env files",
            }
        }
    return {}
```